Getting a presentation out of the chat can mean a PDF file, a PowerPoint file, a shared deck, or the deck opened in the editor. All four of these options are named in the Claude marketplace listing for a plugin that creates and revises presentations with the user in conversation, the Beautiful.ai plugin.